**Inscribe and the Automation of Financial Risk Review**

Inscribe is a small financial services company in North America whose customers are banks and fintechs. Its products, called AI Risk Agents, automate fraud detection, document verification and risk analysis, and they are powered by Claude through the Claude Platform.

Anthropic's case study of Inscribe describes the problem behind the company's work in two parts. Fraud tactics are becoming more sophisticated as digital transactions surge. At the same time, manual review, once a reliable safeguard, now creates bottlenecks that hold back growth and customer satisfaction. Inscribe saw this pain point especially among emerging fintechs and digital-first banks.

Conor Burke, Inscribe's CTO and co-founder, stated the company's mission this way: "We aim to create instant trust in financial services and unlock superhuman abilities for risk teams with AI." The case study notes that this goal called for an AI solution that could automate tasks while keeping strict data privacy and security standards in a highly regulated sector.

Within the AI Risk Agents, the case study assigns Claude three jobs. The first is fraud detection, in which Claude analyzes patterns and anomalies in application data to flag potential fraud. The second is document verification, in which Claude authenticates financial documents, work that reduces the time spent on manual review. The third is risk analysis, in which Claude summarizes complex financial data and provides nuanced risk assessments so that decisions can be made faster.